**`input_tokens_per_minute` workspace limits and cache-heavy requests (Claude API)**

An `input_tokens_per_minute` limit on a Claude API workspace counts every input token, and cache reads are part of that count. As a result, it can reject requests that read mostly from the cache while the organization's limit still has room. The workspace limit applies alongside the organization's limit, and on current Claude models the organization's input-token limit usually has the type `input_tokens_per_minute_cache_aware`, which does not count cache reads.